No token budget to adjust, a thinking depth that Claude sets request by request, and thinking that is placed between one tool call and the next without the developer arranging it: this combination describes one Claude API setting. An agent gets it, on a model that supports the feature, by sending the following:

```
thinking: {type: "adaptive"}
```

Its name is adaptive thinking.